**Claude's tool runner seems to own the conversation. Is there a supported way to step in, say to throw away one reply and ask again?**

Yes. The tool runner, a beta helper in Claude's SDKs that automates the tool-use loop, lets you take over its message history. You do that by changing the runner's messages from inside your loop body, and the method for doing so differs from one SDK to another.

Discarding a response and resending the turn is one of three purposes this serves. The other two are slipping in a follow-up message and constructing the tool result with your own code. For any iteration where you take over, the runner appends neither the assistant message nor the tool results, so keeping the conversation valid becomes your job.